# Briefing: Reading the `~~` Placeholders in the Bio-Research `start` Skill

**Subject.** The `start` skill orients researchers to the bio-research plugin in Anthropic's anthropics/knowledge-work-plugins repository. It refers to most of its MCP servers, the integrations that provide data sources and tools, by placeholder instead of by product name.

**The convention.** A placeholder starts with `~~` and describes a kind of tool. Examples include `~~literature database` and `~~chemical database`. A note near the top of the skill sends readers to CONNECTORS.md if they see unfamiliar placeholders or need to check which tools are connected.

**Placeholders for literature and data.** Every entry in the skill's "Literature & Data Sources" group follows the convention. `~~literature database` stands for biomedical literature search and, in a second entry, for access to preprints in biology and medicine. `~~journal access` covers academic publications. `~~data repository` is for collaborative research data, and the skill names Sage Bionetworks beside it.

**Placeholders for separately installed servers.** Two optional servers carry placeholders too, but the skill gives their download details in full:

- `~~genomics platform` gives access to cloud analysis data and workflows. Its install file is `txg-node.mcpb`, downloaded from https://github.com/10XGenomics/txg-mcp/releases.
- `~~tool database`, from Harvard MIMS, supplies AI tools for scientific discovery. Its install file is `tooluniverse.mcpb`, downloaded from https://github.com/mims-harvard/ToolUniverse/releases.

**Placeholders in sample requests.** The same names appear inside the prompts that the skill suggests to researchers, as in "Search ~~literature database for recent papers on [topic]".